**Archiving a dream on Claude Platform on AWS**

*We use Claude Platform on AWS. Can I reuse the `api.anthropic.com` archive call with a bearer key, or does it look different there?*

It looks different. On Claude Platform on AWS, the request goes to a regional host, is signed with AWS SigV4 using your AWS credentials, and names the workspace in a header:

```bash
curl https://aws-external-anthropic.$AWS_REGION.api.aws/v1/dreams/$DREAM_ID/archive \
    -X POST \
    -H 'anthropic-version: 2026-10-21' \
    -H 'anthropic-beta: dreaming-2026-04-21' \
    --aws-sigv4 "aws:amz:$AWS_REGION:aws-external-anthropic" \
    --user "$AWS_ACCESS_KEY_ID:$AWS_SECRET_ACCESS_KEY" \
    -H "x-amz-security-token: $AWS_SESSION_TOKEN" \
    -H "anthropic-workspace-id: $ANTHROPIC_AWS_WORKSPACE_ID"
```

Only `completed`, `failed`, or `canceled` dreams can be archived, and the action is irreversible. The Dreams API is in research preview.